A wine cellar app written in PHP lets collectors paste in tasting notes, and Claude turns each note into a `Bottle` object. The developer's first draft reads `$message->parsedOutput()->producer` directly, assuming that an object always comes back.

That assumption is unsafe. With structured outputs, the Claude Platform feature that makes replies follow a schema, the PHP SDK signals a failed parse through the return value. `parsedOutput()` gives the model instance on success, and `null` or an error array when parsing fails. An `instanceof` test covers both failure shapes, whereas a test for `null` alone would let the error array through:

```php
$message = $client->messages->create(
    maxTokens: 1024,
    messages: [['role' => 'user', 'content' => $tastingNote]],
    model: 'claude-opus-5-6',
    outputConfig: ['format' => Bottle::class],
);

$bottle = $message->parsedOutput();
if ($bottle instanceof Bottle) {
    echo $bottle->producer;
}
```

Here `Bottle` is a class that implements `StructuredOutputModel` and uses `StructuredOutputModelTrait`.